Before a small organization starts writing a grant or RFP response, five questions can settle whether it should bid. Is it eligible, does it meet the mandatory qualifications, can it handle the compliance mechanics, does it have the capacity to deliver, and do fit and odds favor it? Running them in that sequence puts the fastest bid-killers first. This screening order comes from the go/no-go reference of the grant-rfp-writer skill, part of Anthropic's Small Business plugin in the anthropics/knowledge-work-plugins repository on GitHub.